Which revision of the agent was used for last Friday's attempt, and what time was it meant to start? A comic book shop's developer asks this about the agent that drafts weekly pull-list emails, after editing it several times.

Claude Managed Agents (beta) answers through the deployment run, the record that a scheduled deployment creates for each trigger attempt:

```json
{
  "type": "deployment_run",
  "id": "drun_01abc124",
  "deployment_id": "depl_01xyz",
  "trigger_context": { "type": "schedule", "scheduled_at": "2026-05-09T00:00:00Z" },
  "session_id": null,
  "error": {
    "type": "environment_archived_error",
    "message": "environment `env_01abc` is archived"
  },
  "agent": { "type": "agent", "id": "agent_01ghi789", "version": 3 },
  "created_at": "2026-05-09T00:00:01Z"
}
```

The `agent` field gives the agent's `id` and `version`, here version 3. The `trigger_context` shows a scheduled trigger and its `scheduled_at` time, and `created_at` dates the record. The `deployment_id` ties the run to its deployment. This attempt failed, so `session_id` is null and `error` explains why; a successful run holds the session's ID.